**Request succeeded but the breakpoint wasn't on my last block. Why?**

*I expected automatic caching to always mark the very end of the prompt, or complain if it couldn't.*

Claude's automatic caching, enabled by a top-level `cache_control` field, targets the last *cacheable* block, which isn't always the final one. If the final block is not eligible as an automatic cache breakpoint target, the system walks backward to the nearest eligible block and uses that. It does this silently. If the walk finds no eligible block at all, caching is skipped.

A successful response therefore doesn't prove that the full prompt was cached. In the Python SDK you can print the response's usage with `response.usage.model_dump_json()`.